Blocked attempts deserve a look as well as completed ones when you review agent behavior on a self-hosted Claude Managed Agents server. If the agent tried something risky and was stopped, risk detection, the daily session review, labels the session medium risk. Where the agent carried out the risky act, discovered a way to carry it out, or attempted it, the label is high risk. Review sessions of either kind.